**A Code turn that waits on an Auto mode card**

A turn in Claude Desktop's Code tab can pause on a card about Auto mode's safety check, the review that blocks risky actions, and stay paused until you select **Continue**. This message doesn't stop your work, so you can carry on with the session. On Claude Desktop on third-party (3P) with an LLM gateway, it is worth telling whoever manages the app or the gateway. The wording on the card is **Auto mode switched to its built-in safety check for this session**.